**Organization Owner gets only a personal namespace after login**

An Owner of a GitHub organization may sign in interactively to the official MCP (Model Context Protocol) Registry, which is in preview, and still receive just `io.github.<your-username>/*`. Neither a higher role nor public membership changes this outcome. The cause is the token: it is a GitHub App user token, which has no ability to read organization memberships, leaving the registry with an empty list. This is a known current limitation of the `mcp-publisher login github` device flow, recorded in modelcontextprotocol/registry issue #1468.